**Q: To tweak the reviewer's prompt in the road trip planner, I just edit its file and run setup again, yes? And how do I clean up when I'm done?**

Yes, that is the workflow. To change the model, prompt or tools of either agent in the road trip planner quickstart, edit its file (`agents/plan-reviewer.md` for the reviewer, `agents/roadtrip-planner.md` for the planner) and re-run setup:

```bash
./agents/setup.sh
```

The script runs `ant apply`, which publishes a new version of the Claude Managed Agents agent. New trips pick up that version.

For cleanup, run the teardown script. It archives everything and removes `claude-lock.json`, the file that records the resource IDs:

```bash
./agents/teardown.sh
```